**Sessions that open in a permission mode nobody picked**

Dev runs the developer platform at an insurer whose engineers use Claude Code through Google Cloud's Agent Platform. No one ever set a permission mode. After their sessions moved to Sonnet 5.5, several engineers saw the terminal and VS Code open in auto mode, the mode in which safety checks judge commands.

This follows from Claude Code 2.1.332 (November 25, 2026). That release changed terminal and VS Code sessions moved to Sonnet 5 or Sonnet 5.5 on Bedrock Mantle, Agent Platform and Foundry to start in auto mode if no mode is set. Sessions with a mode already set fall outside the change.

To stop it, Dev sets `disableAutoMode` to `"disable"`:

```json
{
  "disableAutoMode": "disable"
}
```